**Review Checklist for React Native Zoom Meeting Apps**

These checks are drawn from the high-level scenarios for the React Native Meeting SDK in the partner-built Zoom plugin for Claude, found in Anthropic's knowledge-work-plugins GitHub repository. Each group belongs to one scenario, so a reviewer uses the group that matches the app under review.

**Customer-facing mobile attendee app**

- Users open the app on iOS or Android and join meetings from a schedule inside the app.
- The Meeting SDK JWT (JSON Web Token) is supplied by the backend and is short-lived.
- The call to `joinMeeting` includes the meeting number.
- The passcode is included when the meeting requires it.

**Kiosk-style controlled join flow**

- The app operates in a constrained device mode.
- Meeting flags and settings have been used to cut down the meeting controls.
- Each session passes through init, then join, then cleanup. The app enforces this `init -> join -> cleanup` order deterministically, every time.

**Support/field workforce app: platform differences**

- Android settings and iOS settings have been tuned separately. The plugin gives the reason in this scenario: parity between Android and iOS is not guaranteed.
- Fallback handling exists at runtime for feature flags that are not supported.

The groups direct a reviewer to different parts of the system. For the attendee app, attention goes to the token coming from the backend and to the values passed to `joinMeeting`. A kiosk review centers on the session lifecycle and the reduced controls. With a workforce app, the review covers both platforms individually and checks how the app handles an unsupported flag.